**Q: I want my Claude Agent SDK expense bot to refuse messages that have no dollar figure. What should that validation function look like?**

A simple shape in Python is a plain function returning a tuple of `(allowed, message)`. It gives back `(True, None)` when the input passes and `(False, rejection_text)` when it fails:

```python
import re

def has_dollar_amount_check(user_input: str) -> tuple[bool, str | None]:
    if re.search(r"\$\d+", user_input):
        return True, None
    return False, "I need a dollar amount to process this. Please include one (e.g., '$47')."
```

The regular expression looks for a dollar sign followed by digits. Call the function in your run function before you open `ClaudeSDKClient`, and if the first value is `False`, show the message and return. An output check can use the same tuple, with the second value serving as an override message.